The `mcp-server-dev` plugin from Anthropic's `anthropics/claude-plugins-official` repository can be started in two ways. Asking Claude to "help me build an MCP server" triggers its entry skill, `build-mcp-server`. The same skill can also be invoked directly, using the plugin name and the skill name joined by a colon:

```
/mcp-server-dev:build-mcp-server
```